**The two components of Claude for Financial Advisors**

Claude for Financial Advisors, from Anthropic, has two components. Connectors let Claude access the custodians, asset managers and wealth technology providers advisors rely on most, so an advisor can work with a client's information in one place. Skills use that information to help with specific tasks such as meeting prep, portfolio analysis and compliance checks. Anthropic says the skills work "always in service of the advisor's own judgment and style."